**`allowManagedPermissionRulesOnly`: what it limits**

`allowManagedPermissionRulesOnly` is a Claude Code setting that limits which permission rules apply when they come from user, project, local or `--settings` files, or from `--allowedTools`. The key is not restricted to allow rules. It covers ask rules and deny rules as well, so an administrator who sets it should move every rule the organization relies on into managed settings, the settings that the organization deploys.